**When neither managed nor local settings apply in Claude Desktop on 3P on Linux**

A Linux device can end up applying no managed settings while the user's local settings are switched off too. In this state Claude Desktop on third-party (3P) still regards the device as managed, so it doesn't fall back to local configuration. Recovery takes two steps: correct the file, then relaunch the app. The cause is a failed ownership or permission check, for instance a symlink or a world-writable mode, on `/etc/claude-desktop/managed-settings.json`.